**A request costs more than expected after adding a custom tool**

Suppose a developer lets Claude browse a site and also gives it a custom tool for saving results, plus bash for running scripts. The input token count will be higher than the browsing overhead alone, since the custom tool and bash each carry separate costs. The same holds for the text editor tool and the computer use tool. The roughly 6,600 tokens quoted for the default browser use tool (`browser_toolset_20260801`) describe only that toolset.